A deployment lead has watched the agency's new gateway rule turn away a test sign-in to Claude for Government. Now she needs to know that her own colleagues will still get in on Monday.

The rule is a tenant restriction: the proxy injects the `Anthropic-Allowed-Tenant-Ids` header, and Claude for Government refuses any request that authenticates as a tenant not listed in it. To confirm normal access, she sets the proxy's allowlist to the agency's real tenant ID and repeats the request through the proxy. It should succeed.

Anthropic provides the tenant ID during onboarding, and Anthropic support can supply it if it is not on hand. The test still needs valid credentials for that tenant, because the header only narrows access and never grants it. A request that bypasses the proxy carries no header and is unrestricted, so it proves nothing about the rule.